**Give me the steps, in order, for picking up a Claude API response that stopped with `pause_turn`.**

That stop reason means the API paused its server-side tool loop during a long-running turn. Continue it as follows:

1. Append the paused response to `messages`, unmodified, as an `assistant` message.
2. Send the same tools as before, since a tool call may still be waiting to run.
3. If the response includes a `container`, as it does with the code execution tool, send its ID back.
4. Read `stop_reason` on the new response. A continued turn can pause again, so repeat until a different value arrives.
5. Cap the number of continuations, as with any retry loop.

Requests that enable Resumable Messages (beta) continue with the response's resumption token.